# Review comments: migrating a runner setup to the self-hosted Agent Proxy

A teammate proposes moving Claude Code sessions in a self-hosted environment behind the self-hosted Agent Proxy, the public beta proxy that adds saved credentials to requests that Anthropic allows. The proposal keeps this telemetry setting:

```bash
OTEL_EXPORTER_OTLP_PROTOCOL=grpc
```

It also clones repositories over SSH, queries GitHub's GraphQL API, plans to call an internal service with a **Body parameter** credential from Claude Tag, and counts model calls from OpenTelemetry tracing for the Claude API.

**Comment 1, telemetry.** Claude Code's `grpc` export fails through the proxy. Please change it as follows, and allow `POST` to the collector's host and port in a Claude Tag bundle (a named set of access, such as allowed domains) that applies to these sessions.

```bash
OTEL_EXPORTER_OTLP_PROTOCOL=http/protobuf
OTEL_EXPORTER_OTLP_ENDPOINT=<your collector's HTTP endpoint>
```

**Comment 2, git and GitHub.** The SSH clones won't work through the proxy, and the GraphQL queries won't either. Other git and GitHub access needs setup, so the plan should include that work.

**Comment 3, credential type.** Claude can't use a **Body parameter** credential through the proxy. Claude Tag's federated connections have the same limit, so switching to one wouldn't solve this.

**Comment 4, model call counts.** OpenTelemetry tracing for the Claude API can miss the model calls of sessions behind the proxy, so the counts could come out low. Use Claude Code monitoring for these sessions.